**Decision guide: is `max` effort worth it for this route?**

Effort on the Claude API determines how many tokens Claude spends on a response, and `max` is its top level. Work through these questions before assigning `max` to a route in your application.

**Have you measured this model?** Calibration of the effort levels is different for every Claude model. Adopting a model or tuning a route is the moment to run a sweep: send identical prompts at each level and compare tokens and time.

**Did the test use your own traffic?** Real requests from the app are the right input, and the answers need to be read. Token counts show what a level spends, while the replies show what it returns.

**Do you know the size of the step up?** Anthropic's three-run comparison on Claude Opus 5.5, using a prompt that asked for a recommendation in under 200 words, gave these output token ranges:

- `low`: 468–495
- `medium`: 540–569
- `high`: 450–578
- `xhigh`: 655–722
- `max`: 3,352–6,835

The first four levels stayed below 750 output tokens. `max` consumed around 5–10 times what `xhigh` did. Your own numbers will depend on your prompt and model.

**Is your evidence more than one run?** Results fluctuate between runs. In the same Claude Opus 5.5 test, a `high` run used less thinking than any of the `medium` runs. Averages over many prompts are the basis for a comparison.

**Decision.** Choose `max` for a route only if your measurements show a gain there. Without a measured gain, use one of the lower levels.